`entry_text` is an object inside each field entry of `fields.json`, the file that the PDF skill of the research-agent demo (anthropics/claude-agent-sdk-demos) uses for forms without fillable fields. Its `text` value is added as an annotation at the location of the field's `entry_bounding_box`. Two further keys are optional: `font_size`, which defaults to 14, and `font_color`, which takes RRGGBB format and defaults to 000000 (black). The skill's FORMS.md gives these example values:

```
"entry_text": {
  "text": "Johnson",
  "font_size": 14,
  "font_color": "000000",
}
```